**Creating the Anthropic resources that an AKS pod needs for Entra federation**

Before an Azure Kubernetes Service (AKS) pod can exchange a Microsoft Entra token for a Claude API access token, the Anthropic organization needs three resources: a federation issuer for the Entra tenant, a service account, and a federation rule matching the token's claims. There are two ways to create them. One is to submit the values through the Admin API. The other is guided: on the Claude Console's Workload identity page (`platform.claude.com/keys/workload-identity`), the **Connect workload** button followed by the **Microsoft Entra** tile starts a wizard that creates all three.